**I'm overriding `execute` on my browser driver in TypeScript and can't find the parameter types. Where are they imported from?**

They come from two paths in the Anthropic TypeScript SDK, where the browser toolset is in beta. `BetaToolsetCallContext` lives in `@anthropic-ai/sdk/helpers/beta/toolsets`. `BetaBrowserMemberName` and `BetaBrowserMemberInput` live in `@anthropic-ai/sdk/resources/beta`. In this hook, `MyBrowser` is your driver and `log` is your logger:

```typescript
import type { BetaToolsetCallContext } from "@anthropic-ai/sdk/helpers/beta/toolsets";
import type {
  BetaBrowserMemberInput,
  BetaBrowserMemberName
} from "@anthropic-ai/sdk/resources/beta";

class TracedBrowser extends MyBrowser {
  protected override async execute(
    ctx: BetaToolsetCallContext,
    name: BetaBrowserMemberName,
    input: BetaBrowserMemberInput
  ) {
    const result = await super.execute(ctx, name, input);
    log.info(`${ctx.toolUse?.id ?? "-"} ${name}`);
    return result;
  }
}
```

Await the parent call to get the result, and read the call ID with `ctx.toolUse?.id`. Overriding `execute` exposes every default-on member to Claude, so switch off unserved ones with `configs`.